`X-Cma-Extension-Interface` is a header that your own authorization service, or its proxy, may check in a self-hosted Claude Managed Agents deployment. If either one does, have it accept both authorizer versions before the upgrade to 0.20.0. The two releases require different versions: 0.20.0 doesn't start with `@v1`, and the old release accepts only `@v1`. Change `auth.server/authorizer@v1` to `auth.server/authorizer@v2` in the new release's settings, which are `server.config` on Kubernetes.